**What exactly marks a turn boundary for thinking clearing? Every message with `role: "user"`?**

Not every one. For `clear_thinking_20251015`, the Claude API's thinking block clearing strategy (context editing beta, header `context-management-2025-06-27`), a user message made up solely of `tool_result` blocks continues the assistant turn already in progress. Any other user message begins a new turn. Picture a request to fix a failing test that takes four tool calls: all four result messages belong to one turn. When the developer then types "now update the changelog", a new turn starts. If the request ends with that message and `keep` is `{"type": "thinking_turns", "value": 1}`, the thinking from every earlier assistant turn is cleared, including the test-fixing turn.